**The Claude Console won't let me remove a test user. What's blocking it?**

*I edited something else on the Settings tab of my Linked billing app, then tried to delete a tester.*

Those pending edits are the obstacle. The Console prevents removal of a saved test user while the **Settings** tab has unsaved changes. For a Linked billing app (Claude Platform OAuth, beta), proceed in this order:

1. Clear the pending edits by clicking **Save changes** or **Discard**.
2. Take the person's address off the **Test users** list.
3. Click **Remove** when the Console asks you to confirm.

There's no need to click **Save changes** afterward. Be sure before confirming, because removal ends every connection to your app that the person approved.